**Q: I'm new to ops work and our team uses Anthropic's Operations plugin. When `/runbook` lays out the actual steps, what goes into each one?**

Every step in the Procedure section has a number and a name, followed by three parts. In the skill's template a step looks like this:

````markdown
#### Step 1: [Name]
```
[Exact command, action, or instruction]
```
**Expected result:** [What should happen]
**If it fails:** [What to do]
````

The code block holds the exact command, action or instruction to carry out. The "Expected result" line says what should happen, so the person running it can tell whether the step worked. The "If it fails" line says what to do otherwise. Step 2 repeats the same shape.